A fitness wearables company's internal console maps each error code to one help text. A colleague who had only tried to let Claude reach a website got the advice "check your credential's hosts", which made no sense to him. The mapping assumed that a code starting with "credential" always concerns a secret.

In the Claude Tag API, a beta for Claude Enterprise organizations only (header `anthropic-beta: experimental-claude-tag-2026-10-21`), `credential_host_restricted` can come from two kinds of request, both with status `400`. A credential request gets a message that begins with `allowed_hosts` or `auth.token_endpoint`. A request for a domain entry, the Bundle rule that allows or blocks hosts, gets this one:

```text
match.hosts: a network rule of the organization that this API cannot change blocks requests to a host
```

The console needs a second help text for domain entry requests: drop the host, or change the block entry in claude.ai.